Publishing split metadata sends Claude's OAuth calls through a Claude Enterprise MCP tunnel by editing two documents, the authorization server's metadata and the MCP server's. The authorization server needs its tunnel route first. The edits are visible to every client that reads either document, and all of them receive tunnel hostnames. Clients on your own network, such as Claude Code on a member's computer, then can't sign in. If you have such clients, use the connector setting **Tunnel OAuth configuration** in place of the edits.